**Writing our incident runbook. For a compromised agent identity signing key, do authorization servers need to be involved?**

They do, in two ways. In self-hosted Claude Managed Agents, the signing key signs workload authorization grants (beta), the short-lived JWTs that your server trades for agents' OAuth tokens. Its holder can sign as any agent, and a leaked key works until every authorization server drops it.

1. Right away, the operator follows each leak rule from the agent identity issuer setup. Authorization servers count among the receivers that those rules cover.
2. Each authorization server revokes your agents' tokens.

Add a caveat to the runbook: revoked tokens can keep working until they expire.